**Seeing the parent session's pending work when a subagent stops**

When a subagent stops, a hook callback in the Python Agent SDK (`claude-agent-sdk`) can inspect what is going on in the parent session. Background work still in flight there is listed as `BackgroundTaskSummary` items, and scheduled tasks scoped to that session are listed as `SessionCronSummary` items. The first list is under `background_tasks` and the second under `session_crons`. Either key may be absent, because `SubagentStopHookInput`, the input type of the `SubagentStop` event, marks both as optional.

```python
async def on_subagent_stop(input_data, tool_use_id, context):
    tasks = input_data.get("background_tasks", [])
    crons = input_data.get("session_crons", [])
    print(len(tasks), len(crons))
    return {}
```